**What do I need to turn on task budgets? Which API, and any special header?**

Three things: the Claude Messages API, a supported model, and the beta header `task-budgets-2026-03-13`. A task budget gives Claude an advisory token allowance for a whole agentic loop. Supported models on the Claude API include Claude Opus 5.6, Claude Sonnet 5.6, Claude Haiku 5.5 and Claude Opus 4.7. The Python SDK takes the header through `betas`:

```python
client = anthropic.Anthropic()

with client.beta.messages.stream(
    model="claude-opus-5-6",
    max_tokens=128000,
    output_config={"task_budget": {"type": "tokens", "total": 64000}},
    messages=[
        {"role": "user", "content": "Review the codebase and propose a refactor plan."}
    ],
    betas=["task-budgets-2026-03-13"],
) as stream:
    response = stream.get_final_message()
```

The list of supported models varies by platform.